Priya runs support for a tutoring app built on Claude. Her team wants one badge per student that shows whether Anthropic is limiting service to that person, and so far an engineer has been guessing from complaint tickets.

The Claude API's beta user profiles feature supplies this value. A user profile is a record of one end customer, created with `POST /v1/user_profiles`. The returned `BetaUserProfile` object has an `enforcement_status` field with four possible values: `unrestricted`, `pending`, `restricted` or `banned`. Anthropic derives it from the profile's open enforcement actions (restrictions and bans, listed in `enforcement_actions`) and from any identity check under review.

Priya's engineer can map the four values directly to badges. The field is absent under the `user-profiles-2026-09-04` and earlier beta headers, so an integration that still sends one of those headers won't receive it.